**Classic projects and their newer counterpart**

A classic project in claude.ai groups chats: several separate conversations sit under one project. Projects in the new projects experience are built differently. Each one is a single ongoing conversation, and inside it Claude coordinates related work and opens a thread for every task. The Compliance API, whose project endpoints are available only to Claude Enterprise organizations, returns both kinds, so an integration that reads projects should expect either structure.